**Nobody here remembers what data retention mode our AWS account uses on `bedrock-runtime`. Is there a command that shows it?**

Yes, the AWS CLI has one for Amazon Bedrock:

```bash
aws bedrock get-account-data-retention --region us-east-1
```

It shows the account's current data retention mode on the `bedrock-runtime` endpoint. If you're setting up zero data retention (ZDR) for end customers, run it before you switch the mode to `none` and write down the result. You need that value if something fails. For example, when a test request returns a `ValidationException` about the retention mode, you set the earlier mode again and contact your Anthropic account team. This step of the setup is done in each AWS region that you use, so note the mode for each one.